**We're moving to a different Claude model and already have timings for each of our speed tweaks. I was going to quote the old savings for the new setup.**

Treat those savings as estimates. A latency change measured on one Claude model is only an estimate on another. In a measured latency search, which weighs many changes on your eval, a stack of changes counts only once that exact configuration has been measured, meaning that model, effort level and thinking setting with those changes switched on. For this reason the search runs its combinations of changes on each configuration carried forward. Run the stack on the new model through the eval before you count its gain.